"We never picked a setting, so I assumed we had the recommended one," says a developer whose agent upgrades dependencies across an airline's crew-scheduling repositories. The agent runs on Claude Opus 4.8, and its requests contain only a model, a token limit and messages.

Such requests run at `high` effort. Effort controls how many tokens the model spends, and when it is omitted, both Claude Opus 4.8 and Claude Opus 4.7 fall back to the API default of `high`. That is one step under `xhigh`, the recommended start for coding and agentic work on these two models. A level other than `high` applies only when the request names it, and the value passed overrides the default. These Messages API fields do that:

```json
{
  "model": "claude-opus-4-8",
  "output_config": {"effort": "xhigh"}
}
```

At `xhigh`, `max_tokens` should also be large.